`/claude-api latency-optimize` names two places for a setting that is only being measured: a test runner, or behind a flag. When the claude-api skill's latency workflow wants to time how a setting affects the wait in a Claude API application, it keeps the setting in one of those two places. The requirement is part of the ground rule on editing, under which an edit also remains a proposal until it has been measured.